**"Delete API key" in the Claude Console**

"Delete API key" is the menu option that revokes a Claude API key. To use it:

1. Log into your Claude Console account.
2. Go to the API keys page at platform.claude.com/settings/keys.
3. Click the menu, shown as three horizontal dots, next to the key in question.
4. Select "Delete API key."

Anthropic recommends doing this immediately if you suspect that the key may be compromised.